Students on a physics homework site complain that the tutor's explanation appears all at once. The developer is puzzled, because the page already holds an open stream to the tutor's session, yet no partial text ever comes through it.

Partial output is opt-in. In Claude Managed Agents (beta), StreamEvents sends live previews, which are `event_start` and `event_delta` events, when the client asks for them with the optional `event_deltas[]` parameter. Its value names what to preview: `agent.message` or `agent.thinking`.

```
GET /v1/sessions/{session_id}/events/stream?event_deltas[]=agent.message
anthropic-beta: managed-agents-2026-04-01
```

With `agent.message`, the site gets previews of the tutor's message and can handle `event_start` and `event_delta` to draw the text progressively. The value `agent.thinking` opts in to previews of the agent's thinking. The parameter belongs to this server-sent events (SSE) endpoint, so the homework page adds it to the streaming request that it already makes.